A law student drafting a client letter that mentions a deadline sees a warning on the output telling him to check with his professor, and wonders whether the draft has already been sent to her for approval. It has not. His clinic uses Anthropic's legal-clinic plugin with the supervision style called configurable flags, informal review, which the professor chose during the cold-start interview, the plugin's one-time setup.

In this style, certain triggers, such as deadlines, sensitive topics and court filings, mark the output with "CHECK WITH [PROFESSOR] BEFORE SENDING". There is no formal queue mechanism behind the message, and the student is responsible for checking in. He has to bring the letter to the professor himself before sending it. A queue that holds work for approval exists only under a different style, the formal review queue.